**What's inside the Chess Analysis plugin? Any outside connection?**

Two components come with Chess Analysis, the Claude marketplace plugin for reviewing finished chess games. The first is Pagespool for Stockfish, which connects to `api.pagespool.com`; Stockfish is the chess engine that Claude has check each move. The second is named `chess-analysis`, and it is meant for requests to review or analyze a finished game. So the answer on connections is yes: the plugin's listing names `api.pagespool.com` as the address that Pagespool for Stockfish connects to.